**Can a Claude fallback credit retry use a different effort level?**

*`output_config` has to match the refused request, so I take it effort is locked?*

Effort is an exception on three platforms. Fallback credit is the beta in which a retry on a fallback model redeems a refusal's token. On the Claude API, Claude Platform on AWS and Microsoft Foundry, that retry can change the top-level `output_config.effort`, add it, or remove it.

This allowance doesn't apply in two situations:

* The token came from a message thread.
* The retry also has to leave out `thinking` or `output_config.task_budget`.

Check which platform you're calling before relying on it, because Amazon Bedrock and Claude Models on Google Cloud aren't among the platforms this rule covers.